A real-estate chat tool written in Python calls `client.messages` and turns each response block into a dictionary with `model_dump()` before saving it. Once summaries entered the saved history, the Claude API began rejecting follow-up requests.

Those summaries are `compaction` blocks from on-demand compaction (beta, header `compact-2026-09-04`), and they must be resent exactly as received. A plain `model_dump()` inserts `citations: null` and `text: null` into the block, and the API refuses the altered version.

The recommended route in the Python SDK is `client.beta.messages`, placing `summary.content` directly in the history. Code that stays on `client.messages` and serializes blocks by hand has two safe options, `to_dict()` and `model_dump(exclude_none=True)`. With `summary` as the compaction response, either line works:

```python
blocks = [block.to_dict() for block in summary.content]
blocks = [block.model_dump(exclude_none=True) for block in summary.content]
```